Who operates the service is what separates the two ways of running Claude Code on Google Cloud. When Google runs it within Agent Platform (the former Vertex AI), the offering is Google Cloud (Google managed), and the variable to set is `CLAUDE_CODE_USE_VERTEX`. When you want the Claude API that Anthropic operates, accessed by way of your own Google Cloud project, the offering is Google Cloud (Anthropic managed), and you set `CLAUDE_CODE_USE_ANTHROPIC_GOOGLE_CLOUD`.